Postcard captions at a photo-printing service are meant to begin "Greetings from", so the developer supplies those words as the last `assistant` message, a prefill that Claude Opus 4.5 continues. Wanting a tidy gap before the place name, they type a space after "from". The Messages API now returns a 400 error.

On Claude 4.5 and earlier models, a prefill may not end in whitespace. The `message` inside the 400 error names the cause, so it is the first thing to read. Removing the trailing space solves the problem, and in Python a strip guards against it:

```python
prefill = "Greetings from ".rstrip()
messages.append({"role": "assistant", "content": prefill})
```

This rule matters only where prefills work at all: Claude 4.5 and earlier models that aren't retired on the platform in use. All other models reject any prefill with a 400 error.